A stream handler for the Claude API has to recognize each event type that it may receive, and a response parser has to know the available fields and the possible stop reasons. A developer writing either piece, or one who meets an unfamiliar stop reason in a log, can look the values up in one place. That place is the Create a Message reference, `https://platform.claude.com/docs/en/api/messages/create.md`.